**If I don't like the story Claude picks for my QuickDesign video, I can change it before any credits are spent, right?**

Yes, that is the intended flow. The narrative-arc reference of the QuickDesign skill, published in the anthropics/claude-plugins-community repository, instructs Claude to surface the storyline, written as one line per segment, in the plan summary it presents to you. The stated purpose is to let the user okay or redirect the arc before generation burns credit. So for a multi-segment video you should see the beats laid out first, such as a subject pointing at something, then turning to camera, then waving, and you can approve them or ask for a different arc at that point.